**Q: Does `claudeAiImport.automatic3pImport` copy only chats?**

No. In Claude Desktop on 3P (third-party deployments), this boolean copies the computer's earlier third-party sessions once, in the background, independent of `enabled`. Unset means off except in Admin Console organizations. Without the Admin Console, also set `deploymentOrganizationUuid`; only sessions stored before then are copied.

Most copied chats and tasks continue without confirmation. Without asking, it copies more, such as:

- Memory, global and project instructions, Instructions for Claude, and project descriptions, used at once, unreviewed.
- Project and task folders, which Claude can read and change.
- Scheduled tasks, which run if they were on. One in Auto or bypass permissions mode gets Auto mode if its tab offers it (`autoModeEnabled`).
- Artifacts.
- Uploaded plugins, which can run programs, unless `userPluginUploadsEnabled` is off.
- Saved skills, unless `skillCreationEnabled` is off.